**Since everything runs in one container, my reviewer subagent in Claude Managed Agents already knows what the user told the coordinator, right?**

That assumption will cause trouble. In a Claude Managed Agents multiagent session (beta), each agent runs in its own thread, a context-isolated event stream. Threads share the container and filesystem, but they don't share conversation history or tools. Your reviewer can't see the user's conversation with the coordinator, and its tools come from its own agent config.

Information reaches a subagent in two ways: the coordinator states it in the delegated message, or writes it to disk where the subagent can read it. If the user said "only flag changes to the billing module," the coordinator has to pass that instruction along by one of those two routes.